A client can check whether its copy of a memory is stale by hashing the UTF-8 bytes of the text locally with SHA-256. The result matches the server's digest for the same content because the server performs no normalization. The same locally computed value also works in a `content_sha256` precondition when updating. The server's digest, 64 characters of lowercase hex, appears in the Anthropic Terraform provider as the read-only `content_sha256` attribute of `anthropic_beta_bedrock_memory`.